# Briefing: The Five Rules for Skills Built by ppt-template-creator

**Subject.** `ppt-template-creator` is a skill in the financial-analysis plugin of Anthropic's `anthropics/financial-services` GitHub repository. It produces skills, not presentations: from a user's PowerPoint template it builds a reusable skill that can generate presentations later. Five PPT-specific rules apply to whatever it generates.

**Rule 1, "Template in assets/".** The .pptx file is always bundled with the generated skill, in its `assets/` folder.

**Rule 2, "Self-contained SKILL.md".** All instructions are embedded in the generated SKILL.md, with no external references. Together with the first rule, this gives the following structure:

```
[company]-ppt-template/
├── SKILL.md
└── assets/
    └── template.pptx
```

**Rule 3, "No manual bullets".** Hierarchy comes from python-pptx's `paragraph.level`. Bullet characters are not typed into the text, because formatting is handled by the slide master.

**Rule 4, "Delete slides first".** Any slides already in the template are always cleared before new ones are added. The generated SKILL.md does this right after opening the file:

```python
while len(prs.slides) > 0:
    rId = prs.slides._sldIdLst[0].rId
    prs.part.drop_rel(rId)
    del prs.slides._sldIdLst[0]
```

**Rule 5, "Document placeholders by idx".** A placeholder is a slot on a layout, such as a title, subtitle or footer, and python-pptx exposes its index as `placeholder_format.idx`. These idx values are specific to each template, so the generated skill has to record them for the template it bundles.

The first two rules govern how the generated skill is packaged and written, the third and fourth govern how slides are built, and the fifth governs what the skill records about its template.